Enrollment in a champion-moved sequence is the next step only for a champion whose move rates Strong fit and whose new company is not a customer; the contact and the company are saved first, and the contact-actions skill handles the sequence. With a Possible rating, the champion is instead saved and placed in a segment called "Champions — moved" for review. These two paths belong to the watchlist skill in the Common Room plugin.